A designer at a packaging company complains that Claude rejected her oversized upload. The developer looks in the organization's audit log for the file's name and finds no entry at all.

With file checks, a beta part of Inference hooks for Claude Enterprise, uploaded files are held for a verdict from the organization's AI security server. The Activity Feed gains a record in two cases: a denied file, and a file that proceeded because no verdict could be obtained, which is recorded only while **Enforce verdicts** is on and **Mode** is **Allow the request**. Such a record says that it concerned a file and holds no other file data, so searching by name would fail regardless.

Three cases add nothing: a file refused for its size, as here; a file refused with no verdict; and a file that proceeds because Anthropic can't read whether the organization may use Inference hooks.